Creating an API token on Meta left one app founder lost in the interface, and he got through it with Claude's guidance. His habit was to send screenshots for Claude to analyze, then use that analysis to be led through "even the most complex UX." He regarded vision as Claude's most under-appreciated capability. This view belongs to Respiro's Kostiantyn Vlasenko, whom Anthropic profiled on May 1, 2026.